**Design note: what the safety classifier decides in Claude Desktop's Auto mode**

Auto mode in Claude Desktop on 3P hands some decisions to a safety classifier instead of an approval prompt. Administrators who write a `toolPolicy`, the per-tool approval setting on a `managedMcpServers` entry, need to know which decisions those are.

*Allowed tools are still reviewed.* In the Claude tab, Auto mode's classifier examines calls to a tool set to `"allow"` and can block them. Claude Desktop sometimes switches a task or scheduled run to Manual, for example when the task's model doesn't support Auto mode. The `"allow"` entry then still applies, and no classifier reviews the call.

*GitHub's irreversible actions.* Some irreversible actions of a built-in server need an `"allow"` under the tool's exact name to run unprompted in tasks. From Claude Desktop 19.39161.1, GitHub's irreversible actions don't need that entry when a task runs in Auto mode. The classifier rules on them, and the user sees no prompt.

*Claude's own actions.* On macOS and Linux, in Auto mode in the Claude tab, the classifier decides whether Claude may save a skill, open a folder by its path, or create, change or delete a scheduled task. Scheduled runs are an exception: they still ask before creating, changing or deleting a scheduled task.

*Two additions.* Claude Desktop 20.12914.0 and later extend the same treatment to Claude starting one of the user's scheduled tasks right away, and to a scheduled run pausing its own task.

The organization's `"ask"` and `"blocked"` policies still apply alongside these classifier decisions.